An Admin or Owner in a Claude for Teams or Claude for Enterprise organization who wants to see how the team uses Claude Code navigates to claude.ai/analytics/claude-code. Those two roles are the ones that can view the page. The page at that URL is the Team and Enterprise version of the Claude Code analytics dashboard, and both plans share the same address.